An integration engineer who has worked on Zoom Phone moves to a project for a sales team's recorded conversations. Out of habit he writes permission strings ending in `:master`, then wonders whether they exist for this product.

For Zoom Revenue Accelerator's Accounts and Conversations endpoints, they are not listed. This is according to the granular scopes reference in the Zoom plugin, a partner-built Claude plugin in Anthropic's knowledge-work-plugins repository, which maps Zoom API endpoints to OAuth scopes. Revenue Accelerator scopes start with `zra:`, and those endpoints come with an unsuffixed scope and an `:admin` scope. "Get indicators settings" is typical:

```
zra:read:indicator
zra:read:indicator:admin
```

One endpoint differs. "Get a user's playlist" lists only the unsuffixed `zra:read:list_conversation_playlists`, with no `:admin` form either. He should drop `:master` for these endpoints and use the plain scope for playlists.